**OIDC identity federation in the Claude Code GitHub Action**

OIDC identity federation is the authentication method that the Claude Code GitHub Action uses when inference is routed through a cloud provider. It applies to all three supported providers: Amazon Bedrock (`use_bedrock`), Google Cloud's Agent Platform (`use_vertex`), and Microsoft Foundry (`use_foundry`). Federation takes the place of a Claude API key, and as a result you store no static cloud credentials in the repository.